Hana has inherited a buyout workbook from a colleague who left, and she needs to see at a glance which numbers were typed in and which are calculated or pulled from another sheet.

Models completed under the lbo-model skill, part of the model-builder plugin in Anthropic's financial-services GitHub repository, are meant to show this through color. The skill's formatting checklist for LBO (Leveraged Buyout) models sets four colors. Hardcoded inputs are blue (0000FF). Calculated formulas are black (000000). Links to cells on the same tab are purple (800080). Links to other tabs are green (008000).

The same checklist has Claude confirm that all numbers are right-aligned, that appropriate number formats are applied throughout, and that no cell shows an error value such as #REF!, #DIV/0!, #VALUE! or #NAME?.